`--source <path>` is an optional argument to the `modernize-preflight` command of the code-modernization plugin for Claude Code. It names a directory, absolute or relative, where the code really lives. Claude is told to check that the directory exists and is neither the filesystem root nor the user's home directory. Only if `legacy/$system` (`$system` being the system name) does not exist yet does Claude create the link:

```
mkdir -p legacy && ln -s <absolute path> legacy/$system
```

On Windows it is a junction:

```
cmd /c mklink /J legacy\$system <absolute path>
```

If `legacy/$system` already exists and points elsewhere, Claude says so and changes nothing.